**Question from a newcomer:** I'm making a form where teammates add credentials to a Claude Tag Bundle. Can the name box be optional, or a multi-line text area for descriptions?

**Answer:** Make it a mandatory, single-line input. The name maps to `display_name`, a required string in the Claude Tag API (beta, Claude Enterprise organizations only), and three checks apply. It has to stay on one line, it can't be blank, and the text `sk-ant-` can't appear anywhere in it. "Cloud Storage reports" passes all three. Validating in your form saves a round trip, because a refused `display_name` causes the API to store nothing from that request. The Java and PHP SDKs spell the field `displayName`, while C# and Go use `DisplayName`.